Two files come out of the canvas creation step: the artwork, as one downloadable .pdf or .png, and a .md file holding the design philosophy it was based on. The design philosophy is the description of an aesthetic movement that Claude writes before making the piece. This pairing is the final output specified by canvas-design, a skill in the anthropics/skills GitHub repository from Anthropic.